"Learn to work agentically" is a part of AI Fluency for Scientists (beta) on Claude Academy. It observes that in a chat the user directs every step, so the AI saves time only while the user is there. Working agentically means handing over a whole workflow and knowing whether the result can be trusted. Learners end this part with a tested skill that does some of their work the way they would, and an agent that reports on their field every week.